**Why per-turn token counts drop in the middle of an agent run**

A log of tokens per turn can climb for several turns, fall sharply, and then climb again. The fall appears on the turn that follows a compaction event, because that turn starts from a summary of the conversation and no longer from the full history. The November 24, 2025 Claude Cookbook tutorial reported this non-linear pattern for an agent processing support tickets. It comes from SDK-based automatic context compaction, which the `compaction_control` parameter of the Anthropic Python SDK enables. With Opus 4.6, server-side compaction was the recommended approach.